A key ARN is what the bucket's default encryption points to, and S3 Bucket Key is enabled alongside it. Follow that ARN and you reach a single-region KMS key with rotation switched on, located in the bucket's own AWS account and region. This pairing is what the setup file produces for EFS customer-owned storage on Amazon S3, a beta Enterprise Frontier Safeguards feature that keeps Sealed Safety Data in your cloud account.